**Haiku to Opus keeps the reasoning; Opus to Haiku does not**

Hand a conversation from Claude Haiku 5.5 to Claude Opus 5.6 and the earlier reasoning comes along. Reverse the direction and Claude Opus 5.6's reasoning stays behind, as it does for every destination model, rollbacks and refusal fallbacks included. The inbound path is also open from Claude Sonnet 5.6, Claude Opus 5.5 and earlier Opus, Sonnet and Haiku models, plus exactly two Fable and Mythos models: Claude Fable 5.2 and Claude Mythos 5.2. This asymmetry is how reasoning carryover works for Claude Opus 5.6.